**Q: On older Claude models I set `budget_tokens` to size the reasoning. Is that still the knob on Haiku 5.5?**

The control for thinking depth on Claude Haiku 5.5 is the `effort` parameter. `budget_tokens` belongs to extended thinking, the manual mode on earlier models. Haiku 5.5 uses adaptive thinking, which is on by default: the model decides when and how much to think, and `effort` steers that decision.

When you leave `effort` unset on the Claude API, `claude-haiku-5-5` uses `medium`. The setting matters for speed too, since actual latency depends on thinking effort along with prompt length and output length.